Before bumping a Claude SDK dependency in a project that manages Agent Skills, compare the target version with these thresholds: Ruby 1.67.0, C# 12.44.0, PHP 0.45.0, Java 2.59.0, Go 1.68.0, TypeScript 0.122.0, and Python 1.2.0. Anything earlier is typed to the response shapes of the `skills-2025-10-02` beta, and a project relying on those types should remain there until its migration is done. At or above the threshold, the header is no longer sent and results match those of `client.skills`. The namespace affected is `client.beta.skills`.